A summer intern wonders whether a company's growth and income numbers can simply be typed as a sentence at the bottom of a profile slide, or dropped in from a web page's table. The fsi-strip-profile skill, part of the investment-banking plugin in Anthropic's anthropics/financial-services repository, rules out both. It tells Claude: "Always use native PptxGenJS tables or charts - NEVER plain text prose or HTML tables." PptxGenJS is the JavaScript library the skill uses to create slides, and its table call is `slide.addTable()`.

Two patterns are marked incorrect. One is a plain-text note such as `Note: FY2024 revenue growth +1.0%, Net Income $5.1B...`. The other is HTML tables that don't convert properly to PowerPoint. The intern's numbers therefore belong in a `slide.addTable()` table or a `slide.addChart()` chart.